**`jwks.discovery` and `jwks.explicit_url`**

In the Anthropic Terraform provider's `anthropic_federation_issuers` data source, `jwks.discovery` and `jwks.explicit_url` are nested under an issuer's `jwks` attribute, which describes how signing keys are obtained. `jwks.discovery` contains `discovery_base`, set when the discovery URL differs from `issuer_url`. `jwks.explicit_url` contains `url`, the JWKS (JSON Web Key Set) endpoint. Each of the two also has `ca_cert_pem`, an optional custom CA in PEM format for TLS verification of the JWKS fetch.